**`/reload-plugins` after resolving a plugin name clash in Claude Code**

`/reload-plugins` is the in-session command that finishes a switch of hooks between two same-named Claude Code plugins. First disable or uninstall the copy that holds the name, which is the one whose hooks currently run. Then run:

```
/reload-plugins
```

The reload registers the hooks of the remaining copy and clears the note on the `/plugin` **Errors** tab (a note shown in v2.1.296 or later). A holding copy that managed settings turn on can't be disabled.